**Claude Haiku 5.5 and Claude Haiku 4.5 on Google-managed Claude**

Claude Haiku appears twice in the model list of Claude Models on Google Cloud (Google managed). Claude Haiku 5.5 has the Agent Platform API model ID `claude-haiku-5-5`, and Claude Haiku 4.5 has `claude-haiku-4-5@20251001`. The two IDs differ in form: the newer one ends at the version number, while the older one adds an `@` and a date. Among all listed models, Haiku 4.5 alone has such a suffix without being marked deprecated.